Output token spending may fall when an application stops asking Claude to write out verbatim excerpts and lets the Claude API deliver them instead. The reason is that one part of a cited response, the text of the supporting passage, is not counted toward output tokens. Applications whose prompts currently request direct quotes are the ones that might see lower costs from the switch. The uncounted field is `cited_text`, and it comes with the citations feature, which links Claude's claims to document passages.